**Is there a first check before debugging anything in EFS?**

*We resell Claude to business clients and have started offering them Enterprise Frontier Safeguards. Our build pinned the client SDK months ago and it has been fine for everything else, so I assumed the version couldn't matter here. Where should troubleshooting begin?*

Begin with that pinned version. When you offer Enterprise Frontier Safeguards (EFS) to your customers, the first troubleshooting step is to make sure that you use the latest version of the client SDK, or of the `ant` CLI if you work from the command line. The samples for downloading the EFS eligibility list and for marking customers as eligible need the latest version. Update first, then move on to the specific error if it is still there.